**How to check a growth pulse before it reaches the owner**

These steps follow the instructions that the growth-pulse skill, in Anthropic's small-business plugin, gives Claude through its gotchas file. The pulse is the growth report the skill writes for a business owner.

1. **Look at the funnel first.** The funnel is the series of stages between a new lead and a customer. Find out how much each stage loses. A stage that loses more than 70% of what enters it becomes the headline sentence of the entire pulse, regardless of how revenue moved.

2. **Split invoiced money from forecasts.** Deal value in the CRM, the system that tracks leads and deals, is not revenue. Put invoiced revenue on one line and open or weighted pipeline on another, and mark the pipeline as a forecast on every occasion, as the file's example does with "(forecast, not booked)". Shown in the same format as real revenue, pipeline looks like money already banked, and owners make hiring plans from it.

3. **Test each budget recommendation.** Before advising an increase or a cut, always set cost per lead against spend. Where a channel is saturating, the file's good answer reads: "Hold budget flat and fix creative before adding more — another 50% of budget likely buys leads at USD 90."

4. **Declare missing attribution.** If revenue can't be traced to a campaign, report what is known: spend, leads and cost per lead. Then explain why the link is absent, for example because the CRM isn't capturing source on closed deals, and propose a remedy such as turning on source tracking. The skill holds that a gap admitted and paired with a fix serves the owner better than a confident fake number.